A cycling club secretary, Daniela Katz, has a dozen new members to link up with before the autumn trip. She would like to know whether Claude can handle those connections for her or whether the travel plugin she is considering deals only with itineraries.

The Tineo plugin, listed in the Claude marketplace, includes a set of friend-management tools, meaning named actions the plugin makes available to Claude:

```
friend_request_send
friend_request_accept
friend_request_decline
friend_request_resend
friend_requests_pending
friends_list
```

The names refer to sending, accepting, declining and resending friend requests, to pending requests, and to a friends list. They fit Tineo's wider purpose of organizing and sharing plans with friends, where Claude can also invite travel companions and assign travelers to individual plans once Tineo is connected. Daniela needs a Tineo account to use the plugin.